**Specifiers in Claude Code permission rules**

A specifier is the part in parentheses in a Claude Code permission rule of the form `Tool(specifier)`, and it narrows the rule to specific uses of the tool. `Bash(npm run build)` matches the exact command `npm run build`. `Read(./.env)` matches reading the `.env` file in the current directory. `WebFetch(domain:example.com)` matches fetch requests to example.com.